# An annotated terminal session: collecting logs from self-hosted Claude Managed Agents on Kubernetes

Four commands give an operator the diagnostic picture of a Kubernetes deployment of self-hosted Claude Managed Agents. They belong in one terminal, because two of them depend on a shell variable that the first one sets.

```bash
server=$(kubectl -n cma-server get deployment -l anthropic.com/role=server -o jsonpath='{.items[*].metadata.name}')
echo "$server"
```

The lookup searches the `cma-server` namespace for the Deployment labeled `anthropic.com/role=server` and stores its name in `$server`. A blank line from `echo` is the cue to check whether `kubectl` points to the right cluster.

```bash
kubectl -n cma-server logs job/$server-migrate
```

This prints the migration log. The migration is the database schema change that runs before the servers start, and on Kubernetes it runs as a Job named after the Deployment. The log is perishable: it can disappear when the Job stops retrying. During an upgrade or a rollback, run this command while `helm upgrade` is still waiting.

```bash
kubectl -n cma-server get job $server-migrate
```

Here the output is the status of that same Job rather than its log.

```bash
kubectl -n cma-server logs -l anthropic.com/role=server --prefix --tail=20
```

The last command selects by label, so it shows the end of every server's log. Server logs pick up where the migration log ends and cover what happens after the schema change. When the end of the log doesn't contain the message you need, replace `--tail=20` with `--tail=-1` to get the whole log for searching.